A developer tuning a recipe-writing agent on Claude Managed Agents wants to read what went into and came out of each turn in her observability backend. She changed `content_mode` on her Python SDK client, yet the turn spans still show no text.

That client setting has no effect on spans emitted by the Claude API. An `anthropic.session.turn` span, which records one agent turn, is an API span, and its content is governed by the telemetry destination, the OTLP endpoint registered in the Console under Settings > Telemetry destinations.

When the destination's content mode is Full content instead of Metadata only, each turn carries `gen_ai.input.messages` and `gen_ai.output.messages`. The first turn of a thread (one agent's conversation inside the session) also carries `gen_ai.system_instructions`, so that is the turn to open for the system instructions. API spans are in beta and available on the Claude API only.